**I have two projects: a boutique hotel site and an internal metrics dashboard. Can I just let Claude Opus 4.8 pick the visual style for both?**

That suits the hotel site better than the dashboard. Claude Opus 4.8's default style uses warm cream backgrounds (about `#F4F1EA`), serif display type, italic word-accents, and a terracotta or amber accent. This look reads well for editorial, hospitality, and portfolio briefs, so a hotel falls in its range.

The same style is a poor fit for dashboards, dev tools, fintech, healthcare, or enterprise apps. For the metrics dashboard, steer Claude Opus 4.8 away from the default by specifying a concrete alternative design, or by having it propose options for you to choose from before it builds.